Dana runs a small consultancy. She produces Word reports, spreadsheets and PDFs for clients, one colleague builds web interfaces, and another is writing tools that connect AI systems to outside services. She asks which installable bundles suit each of them.

In the claude-code-setup plugin, the claude-automation-recommender skill defines plugins as collections of skills that can be installed, and it matches them to the kind of work in a project. For general productivity it recommends anthropic-agent-skills, a core skills bundle. For document workflows like Dana's, it says to install the docx, xlsx and pdf skills. For frontend development it recommends the frontend-design plugin. For building AI tools it recommends mcp-builder, which is for MCP development; MCP servers are external tool integrations such as databases, APIs, browsers and docs.

Dana would get the document skills, her interface colleague frontend-design, and her tool-building colleague mcp-builder.